**Q: Which Claude apps support saved logins? I bounce between a Mac, an Android phone and the Chrome extension.**

Of those three, the Mac app is the one that works. Saved logins, which let Claude sign in to websites for you, are supported in:

- Claude on the web
- Claude for Mac, on macOS 15 or later
- Claude for iOS
- Claude Duet, except in the Android and Windows apps

They don't work yet in Claude for Android, Claude for Windows, or Claude in Chrome. As for browsers, Claude can use your saved logins in the cloud browser and in the built-in browser in Claude for Mac. The feature is in beta and rolling out gradually on Pro, Max, and Ultra plans in the US.